Before installing anything new, Marta, a freelance web developer, likes to know where a tool gets its data. She has found a plugin that promises a summary of her Claude Code activity and wonders what it reads to build that summary.

The plugin is Session Report, from the Claude plugin marketplace on claude.com, and its input is local transcripts. It builds its report from the Claude Code transcripts stored in this directory:

```
~/.claude/projects
```

From those local transcripts, Session Report generates an explorable HTML report of Claude Code session usage, covering tokens, cache efficiency, subagents, skills, and the most expensive prompts. For Marta, this means the report draws on the transcripts under `~/.claude/projects` on her machine. The plugin's marketplace listing also includes a "View source" link, which she can follow to see the plugin's source.